Logs from a used-bookstore listing tool show a strange order: "pricing helper is waiting on call X" appears first, the app's approval of X fails with a 400 error next, and the description of call X turns up last.

This ordering is possible in Claude Managed Agents (beta, header `managed-agents-2026-04-01`). On the primary stream, the session-level event stream, a subagent's `session.thread_status_idle` event can arrive before the `agent.tool_use`, `agent.mcp_tool_use` or `agent.custom_tool_use` events that its `stop_reason.event_ids` lists. A `user.tool_confirmation` sent for a call whose event hasn't arrived yet can return a 400 error.

To avoid the error, make the call's own event the trigger. When that event arrives on the primary stream, check its `evaluated_permission` value, and answer the call if the value is `ask`.